A construction-bidding software vendor has split its Claude API traffic into two workspaces so that customers can apply to Anthropic for zero data retention (ZDR). Its admin recalls accepting the Enterprise Frontier Safeguards terms earlier and tells the developers that the legal step is finished.

It isn't finished. On Claude Platform, the admin must accept the **Platform Zero Data Retention terms** in the Verification Portal, and the Enterprise Frontier Safeguards terms don't replace them. If the terms don't show in the portal, the vendor asks its account team.

After the admin accepts, the developers check that access is on. They don't move any end customer's traffic yet. Each end customer (one of the vendor's customers) stays in the workspace with 30-day retention until Anthropic approves that customer and the vendor reaches the step of moving its traffic.